The finance team's Slack channel can reach a public exchange-rate API through Claude, but the same request fails in the procurement channel and in a buyer's direct message with Claude. The hostname is spelled correctly, so the admin is puzzled.

In Claude Tag, which puts Claude in Slack, an allowed hostname is a domain entry stored in a bundle, and it works only where that bundle applies. The admin should open the bundle from the **Bundles** tab under **Claude's access** in **Organization settings > Claude Tag** and read its **Where it applies** list. For the entry to work in the procurement channel, the list must include that channel, its workspace, a channel group that matches it, or **Slack**. The direct message is a separate matter: a bundle added to a channel doesn't apply in DMs, so the buyer should make the request from a channel.